**I'm new to this and looking for a room in Da Nang. I got the impression the Eno.vn plugin's rental search only covers Ho Chi Minh City and Hanoi. Is that so?**

No, it reaches further than those two cities. The `find-a-rental` skill in the Eno.vn plugin for Claude Code searches eno.vn, a marketplace in Vietnam, across Ho Chi Minh City, Hanoi, Da Nang and the rest of the country. It finds flats, houses and rooms to rent, so a room in Da Nang is within its scope. The skill is meant for anyone who wants a place to rent, and it can also ask the landlord about a listing.